**Q: I put `disableDirectMcpSkills: false` in the Windows HKCU registry and Claude Code still won't use skills from our MCP servers. Where should it go?**

Claude Code ignores a `false` for this key in the Windows HKCU registry, so that value has no effect. `disableDirectMcpSkills` is a managed setting that turns skills from MCP servers (other than claude.ai connectors) on or off. When your organization uses several managed sources, set `false` in the highest-ranked one:

```json
{
  "disableDirectMcpSkills": false
}
```

Check the other sources as well, because a `true` in any admin source keeps the skills off. Anthropic doesn't scan these skills, so allow them only for servers you trust.